If you tell Claude in Claude Code to end the session, the request is followed by a confirmation from you before the session closes. Claude can also bring a session to an end in rare cases where the input has been abusive over a sustained stretch. Both paths use the same built-in tool, `EndConversation`.